# `docker/` and `docker-memory/` compared

Anthropic's claude-quickstarts repository has two self-hosted sandbox demos that run each managed-agent session in a plain Docker container. `docker-memory/` is `docker/` with two additions, and the differences follow from them.

| | `docker/` | `docker-memory/` |
|---|---|---|
| What the container runs | `ant beta:worker run` | The Python SDK's `EnvironmentWorker`, which downloads and syncs memory |
| Environment key in the container | Yes | Never |
| Isolation between sessions | Weaker | Each container holds only its own session's token |

The `docker-memory/` image is `python:3.12-slim` with the `anthropic` SDK (1.9.0 or later) and `rg`, `git`, `curl` and `jq`. Its `worker.py` extracts the sessions token from a per-session secret and calls `EnvironmentWorker.handle_item()`, which covers memory download and sync, tool dispatch, the lease heartbeat and a force-stop on exit.

Keeping the key out of containers leaves `docker-memory/` with three credentials, each with its own blast radius. The org credential (`ant auth login` or `ANTHROPIC_API_KEY`) runs `ant apply` and creates sessions, and it never reaches the sandbox host. The environment key stays in the `start.sh` poller and can do nothing but claim work, and the memory endpoints reject it outright. The session token is all a container has. An agent runs arbitrary bash and can read its own environment, yet it finds nothing there that would let it claim other sessions' work or read their memories.

The cost falls on skills. The skills API accepts the environment key and not the session token, so in `docker-memory/` an agent with skills runs without them, and the worker logs the failed download and continues. There are two ways around this: pass the key in as `docker/` does and accept the weaker isolation, or bake the skill files into the image.